A grants officer had Claude reorganize a folder of reports during a long task yesterday. Today a file looks different, and he is trying to reconstruct from memory what he asked for, what Claude ran and which requests he approved.

In Claude Desktop on Claude for Government, that record exists on his own computer. Chat sessions and Cowork sessions (Cowork is the mode for longer tasks with a local workspace folder) write a local audit log to the user's disk. It records prompt text, Claude's responses, tool inputs and results, and permission decisions. The app doesn't send that log off the device, so he or the IT colleague helping him must consult it on that workstation. The server-side Compliance API is no substitute, because it records identity and configuration events but never tool calls or conversation content.